**I'm new to Zoom Phone. What sorts of things can its API actually reach, beyond just placing calls?**

The tag index in the Phone reference of the Zoom plugin for Claude (anthropics/knowledge-work-plugins repository) shows the range. Tags are the groups that Zoom Phone API operations are sorted into. Call routing is covered by Auto Receptionists, IVR, Call Queues, Call Handling, Routing Rules and Group Call Pickup. Messaging appears under SMS, SMS Campaign, SMS Consent and Fax. Emergency services have Emergency Addresses and Emergency Service Locations. Device-related tags include Phone Devices, Device Line Keys, Firmware Update Rules and Provision Templates. There are also tags for Recordings, Voicemails, Reports, Dashboard and Zoom Rooms. These are a selection from 47 tags in total.